Cloud scheduled tasks, Desktop scheduled tasks, and `/loop` are the three ways to schedule work in Claude Code.

* **Cloud scheduled tasks** (formerly routines) run in the cloud and keep working when your laptop is closed. They are in research preview and available on Pro, Max, Ultra, Team, and Enterprise plans.
* **Desktop scheduled tasks** run on your machine with access to local files.
* **`/loop`** also runs on your machine, scheduling tasks within an open CLI session.